Aisha works full time while studying for the bar. Being quizzed before she has seen a rule leaves her guessing, and she has realized that one subject is missing from her practice questions.

Both fixes run through `/law-student:customize` in the law-student plugin from Anthropic's claude-for-legal repository, and the skill describes what each one does. If she switches her learning style from Socratic to summary-first, `/socratic-drill`, the plugin's drilling skill, "won't ask you to answer first — it'll present the rule and example, then quiz you on application." She is still quizzed, but after seeing the rule. If she adds the bar subject, `/bar-prep-questions` "will include this subject in rotation and weight it higher if you mark it weak." The extra weight depends on her marking the subject weak; adding it alone only puts it in rotation.